# Annotated snippet: routing dropped-thinking reports to the right team (Python)

When the Claude API removes a replayed `thinking` block, the request can still succeed, so a log handler is often the first place anyone notices. With the beta header on, each removal is reported as a `thinking_dropped` entry. This Python function takes those entries as dictionaries and names an owner from the `reason`.

```python
OWNERS = {
    "model_binding_mismatch": "model routing",
    "prefix_binding_mismatch": "history handling",
    "organization_binding_mismatch": "account routing",
}

def owners_for(entries):
    return [
        (e["path"], OWNERS.get(e["reason"], "unassigned"))
        for e in entries
        if e.get("type") == "thinking_dropped"
    ]
```

**Model routing.** The model serving the request cannot read blocks from the model that wrote them. A server-side fallback from Claude Sonnet 5.5 to Claude Sonnet 5 lands here. Claude Sonnet 5 does not read Claude Sonnet 5.5's blocks, so they are dropped, and the response is a 200 whether `prefix_mismatch_behavior` is `"error"` or `"drop_block"`.

**History handling.** The conversation before the block was edited while `prefix_mismatch_behavior` was `"drop_block"`.

**Account routing.** A Claude Sonnet 5.5 block belongs to the account that produced it, or to one linked to that account. When any other account sends it, the block is removed before the model sees it and the request succeeds. The Claude API and Google Cloud Vertex AI report this reason when the beta header is present, and without the header the drop is silent, so the handler receives nothing. No value of `prefix_mismatch_behavior` alters this case, since the history was not edited. Blocks from models earlier than Claude Sonnet 5.5 are free of this binding.